**How to change the model list in a third-party Claude Desktop deployment**

These steps follow the behavior introduced in Claude Desktop v20.12914.0 (2026-12-31) for third-party (3P) deployments. The setting involved is `inferenceModels`, the organization's list of models.

1. **Find the models.** The release added Claude models by name to the model list in Setup. It also added them in the Enterprise Admin Console for Amazon Bedrock outside the US. A model marked (global) lets AWS process requests in any region. Names didn't show for Bedrock Mantle, AWS GovCloud, or Vertex AI in a single region.

2. **Decide what goes first.** From this version, putting another model first in `inferenceModels` replaced most users' earlier picks, and this included scheduled tasks set to Default model. Users could pick again afterward. A newer model of the same family had a narrower effect and replaced only that family's picks.

3. **Account for what keeps its model.** Projects and Code folders kept a model that had been picked for them. The same release made such picks easy to leave in projects on the user's computer: the model chosen in the message box on a project's page was remembered for new work there, while other chats kept theirs. Effort and Thinking were kept for each model.

4. **Deploy the list.** A changed list reached a running Claude Desktop without a restart, unless a setting that needs a restart changed too.

5. **Expect some overlap.** Running work kept its model until it ended, even when that model had been taken off the list, so a removed model could stay in use for a while after the change.